**I saw the MSApps Java LSP plugin marked "Verified" in the Claude marketplace. That means Anthropic confirmed who the developer is, right? And where would I browse to find it?**

That's correct. In the Claude marketplace, the developer tier shown for MSApps Java LSP is Verified, and the listing explains the label this way: "Verified plugins come from developers whose identity Anthropic has verified." The label concerns the identity of the developer, which for this plugin is MSApps. As for browsing, the plugin is filed under two categories, Engineering and Code, which fits its purpose of supplying Java code intelligence to Claude through the Eclipse JDT Language Server (jdtls).